**Q: Which token claims should a Claude Desktop bootstrap server use to decide who's entitled? We have Entra in one business unit and Okta in another.**

A bootstrap server, the endpoint that returns each user's Claude Desktop configuration, should check a stable identity claim against your directory. The claims differ by provider:

- **Microsoft Entra ID:** identify the user by `oid`, the directory object ID. Group or role information comes from `roles` (app roles) or `groups`.
- **Okta:** identify the user by `uid` or `sub`. Groups arrive in `groups`, through a custom claim rule.
- **Generic OIDC:** identify the user by `sub`. The group or role claim is provider-specific.

With any provider, avoid authorizing on `email` or `preferred_username` alone.